Pagination in the Model Context Protocol (MCP) is represented by a token that is opaque, meaning the schema describes no structure inside it. In version 2026-07-28, the token is typed as a string, not as a number or an object. The name of this pagination token type is `Cursor`.

```typescript
// MCP 2026-07-28: opaque pagination token
type Cursor = string;
```